Four details are laid out for an end customer to review in Anthropic's Verification Portal before they accept your enrollment link: your platform, the user profile's ID, their own organization, and when the invitation expires. Your Anthropic organization's name is visible to them once they've logged in. These details appear on the **Link your partner profile** card. **Link profile** accepts, and **Skip for now** carries on with nothing linked. Acceptance is confirmed by **Profile linked**, and the customer remains in the portal, where they can see and apply for their organization's available programs.